**Q: I'm new to this. Could someone give me a command I can paste into a terminal to see our Connector Request Blocks?**

This curl command lists the blocks that stop your members from requesting particular directory connectors in claude.ai:

```bash
curl https://api.anthropic.com/v1/organizations/connector_request_blocks \
    -H 'anthropic-version: 2026-10-21' \
    -H 'anthropic-beta: ce-connectors-2026-09-16' \
    -H "Authorization: Bearer $ANTHROPIC_API_KEY"
```

Set `ANTHROPIC_API_KEY` to an Admin API key with `read:connectors` or `read:org_audit`, or to a Compliance Access Key with `read:compliance_org_data` (accepted only while the Compliance API is enabled). Keep the `anthropic-beta` line, because the request returns `404` without it. The Connectors API is in beta and works for Claude Enterprise organizations only.